# Claude Code 2.1.157: Plugins, Agents, Telemetry and Terminals

Version 2.1.157 of Claude Code, Anthropic's agentic coding tool, changed how plugins are loaded, how dispatched sessions are configured, what telemetry records, and how the tool works with terminals.

A marketplace stopped being necessary for local plugins. Any plugin placed in a `.claude/skills` directory began loading automatically, and the new command `claude plugin init <name>` scaffolds one in that location. The `/plugin` command also gained autocomplete for its arguments, which suggests subcommands, the names of installed plugins, and plugins from known marketplaces.

In `claude agents`, the view from which sessions are dispatched, the `agent` field in `settings.json` started to apply to dispatched sessions. The flag `--agent <name>` takes precedence over that field.

Telemetry became more detailed under one condition. When `OTEL_LOG_TOOL_DETAILS=1` is set, `tool_decision` events include `tool_parameters`, which hold bash commands and the names of MCP (Model Context Protocol) tools or skills.

Terminal handling changed on two fronts. To prevent garbled text, `/terminal-setup` began turning off GPU acceleration in the integrated terminals of three editors: VS Code, Cursor and Windsurf. For users on WSL (Windows Subsystem for Linux), the release repaired image paste with the `alt+v` keybinding, repaired screenshot paste on Windows 11, and added support for images dragged from Windows Explorer.